**What a site writes down for one adverse event**

Documenting an adverse event begins with the participant's own words, which are then translated into medical terminology. The record adds start and stop dates, a severity grade from 1 to 5 on the Common Terminology Criteria for Adverse Events (CTCAE) scale, and a yes or no on meeting serious adverse event criteria. Attribution takes one of five values: Not Related, Unlikely, Possible, Probable or Definite. Action taken, treatment given and an outcome (resolved, resolved with sequelae, ongoing or fatal) complete the entry. This nine-field record is the one prescribed by Anthropic's clinical trial protocol skill.